Tomás administers cloud access for a logistics company. He wants Claude to query the shipments warehouse from Slack through Google's ordinary REST API, and never through the tool-calling endpoints that some Google services expose.

Those are Model Context Protocol (MCP) endpoints, and in Claude Tag's federated agent access the credential-minting block doesn't check tool calls to them. Tomás needs three controls together, on each Google Cloud connection that applies in the channel:

* **IAM**: don't grant `mcp.tools.call` to the federated identity or its service account. Roles such as **MCP Tool User** (`roles/mcp.toolUser`), **Owner** and **Editor** include it.
* **Allowed hosts**: in the **Edit connection** dialog, list each needed service's host instead of `*.googleapis.com` or `www.googleapis.com`.
* **Path prefixes**: in the same dialog, list only the REST paths that Claude needs on each host, with the API version, such as `/bigquery/v2/`.